Installing a Claude Code plugin from an author's own marketplace, the catalog that lists it, can be two actions: add the marketplace, then install. A user can collapse them into one. On v2.1.292 or later the shell does it, and on v2.1.275 or later a slash command does it from within a session. Both forms name the plugin and pass the marketplace's location through the `--marketplace` option.

Shell:

```bash
claude plugin install deploy-helper --marketplace your-org/your-marketplace
```

In a session:

```
/plugin install deploy-helper --marketplace your-org/your-marketplace
```